**Template: asking an Owner to add connectors for MCP servers behind a Claude Enterprise tunnel**

In Claude Enterprise, an Owner (Owner or Primary Owner) creates the claude.ai custom connectors for an MCP tunnel, and the engineer supplies the values. This message covers two routes, `wiki` and `tickets`, on a tunnel whose page shows the domain `abc123.tunnel.anthropic.com`.

> Please add one custom connector per MCP server.
>
> - `https://wiki.abc123.tunnel.anthropic.com/mcp`
> - `https://tickets.abc123.tunnel.anthropic.com/mcp`
>
> The authentication settings to choose and the OAuth client IDs are attached.
>
> 1. Open **Organization settings > Connectors** in claude.ai and click **Add** or **Add connector**.
> 2. Select the custom connector option, and choose **Web** if asked for a type.
> 3. Enter the URL, check or enter the name, and choose the authentication settings.
> 4. Keep **Tunnel OAuth configuration** off and click **Add**.

**Before sending, check three things.**

*The URLs.* Each one is the route name, then the tunnel domain, then the path that the MCP server serves.

*Duplicates.* A server needs only one connector. If this is an additional install of an existing tunnel, leave out servers that already have one.

*The authorization server.* If the OAuth authorization server sits inside your network, or its source-IP allowlist blocks Anthropic, the numbered steps may be the wrong request:

- It has no route on the tunnel: set up OAuth sign-in instead.
- It has a route but no split metadata: set the Tunnel OAuth configuration instead.
- It has both: send the message, but first confirm that `authorization_servers` in the MCP server's `/.well-known/oauth-protected-resource` names that route's hostname. Edit the document if it doesn't, because sign-in can otherwise fail.